**First time integrating Claude Platform OAuth. What do failures from the PAR and token endpoints look like, and could a bad profile ID be why I get `invalid_request`?**

Normally the pushed authorization request (PAR) endpoint and the token endpoint answer a failure with a JSON body holding `error` and `error_description`. Some responses, such as rate limits and outages, use another format that might not be JSON.

A bad profile ID can indeed cause `invalid_request`. The error means a required parameter is missing or invalid, for example:

- `state` is missing.
- The PKCE challenge is missing (PKCE with `S256` is required on every authorization request).
- `user_profile_id` isn't an active user profile in your organization.

Claude Platform OAuth is a Beta Service, so parameters and behavior can change.